**Q: I'm porting from Client View to Component View in the Zoom Meeting SDK for Web. Where does my join error handling go now?**

It goes in a `catch` block. Client View passes an `error` callback to `ZoomMtg.join`, whereas the Component View pattern awaits `client.join` inside try/catch. The field names change too. As the Zoom plugin in Anthropic's knowledge-work-plugins repository describes it, `error.reason` contains the error code and `error.message` contains the description. The plugin's example compares `error.reason` with the string `'WRONG_MEETING_PASSWORD'` to detect an incorrect password:

```javascript
try {
  await client.join({
    // ... options
  });
} catch (error) {
  console.error('Join failed:', error);

  // error.reason contains error code
  // error.message contains description

  if (error.reason === 'WRONG_MEETING_PASSWORD') {
    alert('Incorrect password');
  }
}
```